**An app's Download section in the Zoom App Marketplace**

The Download section of an app in the Zoom App Marketplace is where a signed-in developer gets a Zoom SDK package. The Marketplace reference in the Zoom plugin, a partner-built Claude plugin in Anthropic's `knowledge-work-plugins` repository, gives three steps:

1. Go to the app's **Download** section.
2. Select a platform: iOS, Android, Windows, macOS or Linux.
3. Download the SDK package.